Swapping a long-lived AWS Console API key for a time-limited one changes little in Python code for Claude Platform on AWS, because both kinds of key use the same `api_key` option on the beta client:

```python
from token_generator_for_aws_external_anthropic import TokenGenerator
from anthropic import AnthropicAWS

token = TokenGenerator(region="us-west-2").get_token()
client = AnthropicAWS(api_key=token, aws_region="us-west-2")
```

What differs is the origin of the value. Here it is a short-term API key, valid for up to 12 hours and never refreshed by the SDK, which AWS's `TokenGenerator` class produces from your AWS credentials through `get_token()`.